# Code Review: A CLAUDE.md Change That Adds Verification Instructions

The pull request edits CLAUDE.md, the file that holds the project's instructions for Claude. It was reviewed against the feedback loop practice in Claude Academy's AI-native SDLC playbook, in which Claude checks its own work before an engineer sees it. The proposed text:

```markdown
Please check your work before finishing.
```

**Comment 1: name the commands.** This line doesn't say how to check anything. Running our tests currently takes a sequence of commands and some environment knowledge. Wrap that in a single target, such as `make test` or `npm test`, that exits non-zero on failure. Then list each command in the Commands section of CLAUDE.md with an example of a healthy output.

**Comment 2: use a full verification block.** Suggested replacement:

```markdown
## Verifying your work

- Build: make build (must finish with "Build succeeded")
- Test: make test (all green; never skip or delete a failing test)
- Lint: make lint (zero warnings)

Run all three before reporting any task complete, and paste the output.
If a test fails, fix the code, not the test.
```

**Comment 3: protect the tests.** The last line of the block tells Claude to leave tests alone, but the loop itself needs protecting. An agent fixing code must not be able to weaken the check on that code. Add a hook that blocks edits to test files during a fix task. If we don't add one, the alternative is for reviewers to check each diff and reject any change that touches a test.

**Comment 4: decide whether we want a guarantee.** If the organization wants these controls guaranteed, both should be implemented as hooks: the test-file block from Comment 3, and verification before a task is reported done.